**The `agent` field in a Create Session response**

`agent` has a fuller shape in the response of Create Session (`POST /v1/sessions`, Claude Managed Agents beta) than it needs in the request. A request may pass only the ID string:

```json
"agent": "agent_011CZkYpogX7uDKUyvBTophP"
```

The returned session still holds the full agent definition under `agent`, as an object with `id`, `name`, `description`, `version`, `model`, `system`, `tools`, `skills`, `mcp_servers`, `execution_identity` and `multiagent`.